Two environments in one Claude Managed Agents workspace cannot share a name. That rule explains a 409 that halts the road trip planner quickstart's `./agents/setup.sh` at the environment step: the workspace already holds one under the same name, and `ant apply` has no way to adopt it. Archiving the old environment in the Console before running setup clears the conflict. So does editing the `name` field in `environments/roadtrip-planner.yaml` and running setup again. The colliding name is `quickstart-roadtrip-planner-env`.